**Should an Opus or Sonnet executor be reminded to seek advice?**

For Opus, no: when Anthropic tested reminding Opus executors to call their advisor model, task pass rates dropped slightly. Sonnet executors showed no measurable movement, so anyone who reminds one should take care over when the reminder arrives. The clear beneficiary was Claude Haiku 4.5, whose pass rates climbed by about 7 percentage points. The reminder in question is the mid-conversation nudge for the Claude API's advisor tool, a beta feature in which a lower-cost executor model consults a higher-intelligence advisor model for strategic guidance.